Searching the internal help articles at a software firm has become a chore. Yuki, the support operations manager, keeps finding undated pages, instructions for retired releases, and entries that never surface under the terms agents type.

The `/customer-research` skill in Anthropic's customer-support plugin lists five practices under the heading Knowledge Base Hygiene:

- Date-stamp all entries.
- Flag entries that reference specific product versions or features.
- Review and update entries quarterly.
- Archive entries that are no longer relevant.
- Tag entries for searchability, by topic, product area and customer segment.

Each of Yuki's complaints has a match here. Date stamps deal with the undated pages. Version flags, the quarterly review and archiving deal with instructions for old releases. Tags along the three named dimensions are meant to make entries easier to find.